**Everything or a single page, from async Python code**

An asyncio application that lists Message Batches through the Claude API has two possible goals: every item, or one page of results. With the async client of the Anthropic Python SDK, the keyword in front of the call selects between them.

```python
import asyncio
from anthropic import AsyncAnthropic

client = AsyncAnthropic()


async def main() -> None:
    # One page object
    first_page = await client.messages.batches.list(limit=20)

    # Items from all pages
    async for batch in client.messages.batches.list(limit=20):
        print(batch.id)


asyncio.run(main())
```

A lone page comes from `await`, while the cross-page iteration, known as auto-pagination, comes from `async for`.